A freelance developer, Anjali, has taken over a client's inventory application written with DevExpress tools. Her task list mixes new data classes, screen styling and button logic, and she wants to see by name which kinds of help a Claude plugin offers before adding it.

The Dx Xaf plugin in the Claude marketplace, which targets DevExpress XAF (eXpressApp Framework), lists these skills among its contents:

```
devexpress-xaf-appearance
devexpress-xaf-application-model
devexpress-xaf-business-logic
devexpress-xaf-business-logic-xpo
devexpress-xaf-business-model
devexpress-xaf-controllers
```

Anjali can match them to her list. New data classes fall under `devexpress-xaf-business-model`, dynamic styling under `devexpress-xaf-appearance`, and UI logic under `devexpress-xaf-controllers`. Creating, reading, updating and deleting objects belongs to `devexpress-xaf-business-logic`, with `devexpress-xaf-business-logic-xpo` as its sub-skill for XPO. The `.xafml` files are the subject of `devexpress-xaf-application-model`.